A florist notices that Instagram hides most of her text behind a cut-off, and her opening words are usually a slow greeting. She wants the visible part to do its job and to invite people to request her wedding bouquet guide.

The `instagram-caption` skill in the Saypage plugin for Claude is built around that limit. According to the plugin's marketplace listing, it writes an Instagram caption that works before the "… more" cut. The caption has a first line, a body, one call to action, search words and up to five hashtags. It often includes a "Comment KEYWORD" ask tied to a Saypage DM automation, which sends a direct message to people who comment that word. For the florist, the single call to action could be "Comment BOUQUET", linked to an automation for her guide.